It can be surprising to get a 409 from a request that would have changed nothing. Say another writer already set an agent's description to the exact text that a client is now submitting. The values agree, yet Claude Managed Agents (beta) still refuses the update if it names an outdated revision of the agent. Rereading the agent and retrying is the fix. What triggers the error is a supplied `version` field that doesn't match the agent's current version.